Under "Confirm Event/State Handling," the Zoom plugin's Video SDK Android runbook gives three pieces of advice. Participant state should be keyed by user/session IDs. Subscribe and unsubscribe transitions should be reconciled for video, audio and share streams. Reconnect and device-change events should be treated as first-class state transitions. This is the fourth check in the runbook, which belongs to the partner-built Zoom plugin in Anthropic's `anthropics/knowledge-work-plugins` GitHub repository.